**The 5-minute setting once long pauses reach one turn in ten**

The 5-minute prompt cache setting loses its entry when a pause outlasts it, so the next request writes the prefix again. On Claude Sonnet 5.5, in Anthropic's triage job with pauses of 6 to 32 minutes, it cost 54% more than the 1-hour setting on average when 10% of turns were paused (36% to 73% more across three runs). With 5% paused, the average excess was just 5%. That smaller gap was within run-to-run variation, because the pauses in that draw landed on small prefixes.